**Q: Turns out our prompt tells the Claude app to do one thing and the scoring rubric expects another. Do I just patch it and carry on with the next variant?**

A: Patching forward isn't enough. In the Claude API eval hill-climbing workflow (`/claude-api hillclimb`), this is a "grader disagreement" failure. The bucket has two tells: the prompt and the rubric ask for different things, as in your case, or the model's output looks correct to you but the grader marks it wrong. The remedy has two parts. Fix the grader, then re-grade every variant (each version tried so far) in place, using the outputs already stored. Before you overwrite anything, compare old and new grades to see how many cases moved and whether the ranking of variants changed.